A colleague's demo showed Claude Fable 5.2 narrating its steps on AWS, so the developer of a construction-permit checker plans the same for inspectors. The demo ran on Amazon Bedrock (bedrock-runtime), but this project uses the Messages API on Amazon Bedrock, and the two have different model lists.

The narration is progress updates, short notes Claude writes between tool calls. On Amazon Bedrock they are in beta for five models: Claude Fable 5.1, Claude Mythos 5.1, Claude Fable 5, Claude Opus 5.5 and Claude Sonnet 5.5. Claude Fable 5.2, Mythos 5.2, Opus 5.6 and Sonnet 5.6 are listed only for the bedrock-runtime side.

The developer can pick one of the five, set `thinking.display` to `"updates"`, and send the beta `thinking-display-updates-2026-08-18`. Keeping Claude Fable 5.2 means using bedrock-runtime, where the beta goes in the request body's `anthropic_beta` array.